"This one needs a typed answer — I'll wait" is what Claude is told to say when a setup question cannot be handled with a quick tap, for example what the user does most. Claude then holds off on further questions until a reply arrives. Questions on industry and practice area, by contrast, are tap-through. This pacing instruction appears in the `legal-builder-hub` plugin's cold-start-interview skill, in Anthropic's claude-for-legal repository.